**Q: In the initiating-coverage report template, every figure gets the identical "Company data" attribution no matter what went into it, right?**

Not quite. The Equity Research Initiation Report Template in Anthropic's anthropics/financial-services repository does set a standard source line, the attribution printed under a figure: "Source: Company data, [Firm Name] estimates." For tables that draw on multiple data sources, however, it shows a different line that lists them, such as "Source: Company filings, FactSet, [Firm Name] estimates." The template's format for that multi-source case is:

```
Figure X - [Descriptive Title]
[Table content]
Source: Company filings, FactSet, [Firm Name] estimates.
```

Both versions end with the firm's own estimates, with `[Firm Name]` as the placeholder to fill in.